**Decision guide: matching a task to a tool in the Duvo plugin for Claude**

The Duvo plugin for Claude provides tools, meaning named operations for working with a connected Duvo workspace. This guide matches tasks to tools by their names and covers cases, Clarity processes and access setup.

**Is the task about cases?**
- For new cases, the matching name is `createCases`.
- For labeling cases, it is `assignCaseLabels`.
- For a bulk change, there are three choices: `bulkUpdateCaseStatus` for status, `bulkUpdateCasePriority` for priority and `bulkReprocessCases` for reprocessing.

**Is the task about Clarity, the name Duvo's listing gives to its processes?**
- A new process corresponds to `createClarityProcess`, and a process link corresponds to `createClarityProcessLink`.
- A landscape node corresponds to `createClarityLandscapeNode`.
- Making a process label falls under `createClarityProcessLabel`, while assigning labels falls under `assignClarityProcessLabels`.

Labels need some care, because the plugin has two similar assignment tools. `assignCaseLabels` names cases, and `assignClarityProcessLabels` names Clarity processes.

**Is the task about connections, credentials or integrations?**
- Creating one of these points to `createConnection`, `createCredential` or `createCustomIntegration`.
- The two tools with OAuth in the name are `authorizeMcpOAuth` and `checkMcpOAuth`, one for authorizing and one for checking.

**Does something need attaching to a revision?**
- The three tools named for revisions are `attachRevisionIntegrations`, `attachRevisionLogin` and `attachRevisionSecret`, covering integrations, a login and a secret in that order.